**Q: Does `ip_allowlist_enabled` in the Compliance API just mirror the on/off toggle for the IP allowlist?**

Not quite. In the effective organization settings response (`GET /v1/compliance/organizations/{org_uuid}/settings`), that row is `true` only while two conditions hold together: the allowlist is on, and it has at least one active range. An allowlist that is switched on but has no active range does not read `true`.

The reason is that rows in this response describe the enforced state rather than the last-stored configuration. So the row can't be used to learn the position of the toggle by itself. A `true` value tells you that the allowlist is on and has an active range at the time you read it.